# Code review: a project lister for the Compliance API

This Python function walks `GET /v1/compliance/apps/projects`, the List projects endpoint of Claude's Compliance API. The author's own helper `fetch(page)` sends the request with `limit=100` and the given `page` token, and returns the parsed JSON.

```python
def list_projects(fetch):
    page = None
    while True:
        body = fetch(page)
        for p in body["data"]:
            kind = "sessions" if p["id"].startswith("chan_") else "chats"
            yield p["id"], kind, p["user"]["email_address"]
        if len(body["data"]) < 100:
            break
        page = body["next_page"]
```

**The loop can end early.** A short page does not mark the end. The endpoint may return fewer projects than `limit`, even zero, with `has_more` true, so the exit test belongs on `has_more`.

**The kind is guessed from the ID.** Project identifiers are opaque, and several prefixes exist, including `claude_proj_` and `chan_`. They should be compared as whole strings. The kind comes from `is_coordinated`: true means the project's conversations are remote sessions, and false means they are chats.

**`user` can be null.** The lookup raises an error when the creator's account was deleted, or when the creator no longer belongs to an organization the key may read.

**The token handling is correct.** The code hands `next_page` back as `page` without parsing it, which suits a token whose format may change without notice.

```python
def list_projects(fetch):
    page = None
    while True:
        body = fetch(page)
        for p in body["data"]:
            kind = "sessions" if p["is_coordinated"] else "chats"
            email = p["user"]["email_address"] if p["user"] else None
            yield p["id"], kind, email
        if not body["has_more"]:
            break
        page = body["next_page"]
```